**Q: New to this. To check which of our customers qualify for zero data retention on Claude, do I upload their names to Anthropic? And what does the list file look like?**

No upload is involved. You match your end customers against Anthropic's zero data retention (ZDR) eligibility list on your own systems, so their names don't go to Anthropic for this check. Use whatever tools you have, or the matching script that your account team provides.

The file is a CSV with a header row and two columns, `legal_name` and `domains`. When a company has several domains, semicolons separate them within the `domains` value. Some companies have no domain listed, so your parser should accept an empty value. For each end customer, compare both the domain and the legal name with the list.